A developer on a finance team is watching how Claude Code queries the company's crypto ledger. He notices that a stored rule's JSON config uses keys like `internal_account_id` and `balance_factor`, and he asks whether queries should be written the same way.

They should not. The `tres-rollup-rules` skill in the TRES Finance plugin requires all variable keys and nested input fields to use camelCase, such as `internalAccountId` and `balanceFactor`, and never snake_case. The snake_case keys appear in the `rule` JSON that comes back when existing rollup rules are listed.

The skill also fixes how queries are sent. All GraphQL runs through the TRES Finance MCP connector's `execute` tool, and when Claude is unsure about a query, it validates it with `validate_query` first.